**Before downgrading to an older model**

A history teacher keeps getting close to his usage limit on claude.ai while preparing lessons. His workaround is to select an older model and turn it up as far as it goes, hoping the extra thoroughness makes up the difference.

There is a better first move in Claude Chat and Cowork: stay on the newer model and lower its effort setting. Effort controls how thoroughly Claude works through a task before it replies, and lower effort uses less of the usage limit per task. A frontier model at medium or low effort often outperforms an older model at high or maximum effort. This holds often, not always, so he should compare results on his own material.

He can reselect the newer model, set effort to medium or low, rerun a lesson plan and judge the outcome.